At least 3 sources for every subtopic is the floor set for research in the research agent of Anthropic's claude-agent-sdk-demos repository. Alongside that minimum, the work should include diverse perspectives, flag areas where information is uncertain or conflicting, and note knowledge gaps that could be followed up later. Together these four items form the Quality Standards that end the demo's `/research` slash command file.